# Code Review: Porting an Update Agent Script to Claude Platform on AWS

**The change.** A script that calls the Managed Agents beta endpoint Update Agent was moved from `api.anthropic.com` to Claude Platform on AWS. The author replaced only the host:

```bash
curl https://aws-external-anthropic.$AWS_REGION.api.aws/v1/agents/$AGENT_ID \
    -H 'Content-Type: application/json' \
    -H 'anthropic-version: 2026-10-21' \
    -H 'anthropic-beta: managed-agents-2026-04-01' \
    -H "Authorization: Bearer $ANTHROPIC_API_KEY" \
    -d '{"description": "updated", "version": 1}'
```

**Keep as written.** The content type, `anthropic-version: 2026-10-21` and `anthropic-beta: managed-agents-2026-04-01` match what the direct Claude API request sends, and the AWS form uses those same three values.

**Replace the bearer header.** `Authorization: Bearer $ANTHROPIC_API_KEY` belongs to the direct API form. The AWS form relies on AWS credentials and AWS Signature Version 4 (SigV4) signing in its place.

**Add the signing options.** The curl option `--aws-sigv4` takes `"aws:amz:$AWS_REGION:aws-external-anthropic"`, which names `aws-external-anthropic` as the service being signed for. It is paired with `--user`, holding the access key ID and secret access key joined by a colon.

**Add the two missing headers.** The AWS session token is not part of `--user`; it goes in `x-amz-security-token`. The workspace ID goes in `anthropic-workspace-id`.

**Suggested version.**

```bash
curl https://aws-external-anthropic.$AWS_REGION.api.aws/v1/agents/$AGENT_ID \
    -H 'Content-Type: application/json' \
    -H 'anthropic-version: 2026-10-21' \
    -H 'anthropic-beta: managed-agents-2026-04-01' \
    --aws-sigv4 "aws:amz:$AWS_REGION:aws-external-anthropic" \
    --user "$AWS_ACCESS_KEY_ID:$AWS_SECRET_ACCESS_KEY" \
    -H "x-amz-security-token: $AWS_SESSION_TOKEN" \
    -H "anthropic-workspace-id: $ANTHROPIC_AWS_WORKSPACE_ID" \
    -d '{"description": "updated", "version": 1}'
```

The URL and the `-d` payload are untouched in the suggested version; the edits concern authentication and the workspace header.